The clarity-consent-coverage-discontinuity skill belongs to Clarity Insights Skills - Automations.app, a plugin on the Claude marketplace. As listed, it identifies whether a change in Microsoft Clarity aggregate behavior trends plausibly reflects a discontinuity in consent, masking, tracking or retention rather than a UX change. The skill also prescribes privacy-preserving measurement.